**We sell to small teams and to large enterprises. Some of the big accounts need extra permissions, and a few run on their own server address. I assume one listing in Claude's connector directory can't cover all of that?**

It can. A single listing in Anthropic's connector directory still serves customers who need elevated permissions or their own MCP server URL, and there are two patterns for doing it.

The first pairs the listing with a separate URL. The directory entry carries safe defaults, and enterprise customers add the other URL as a custom connector, meaning a server added to Claude by entering its address. Claude can mark that connector's open MCP Apps **Unverified**.

The second is one listing with a URL pattern, where each user enters their own URL when connecting. It needs the **Verified** label before publication, limits your authentication options, and gets no file transfers.